After a rebrand, a software consultancy stopped using its old email addresses. Jonas, the systems administrator, is closing out the cleanup ticket and wants to confirm that the old domain was really taken off the company's Claude organization, and by whom.

He can check with the Claude Compliance API. In its activity feed, `GET /v1/compliance/activities`, the type `org_domain_removed` (object `OrgDomainRemoved`) records that an organization domain was removed. He narrows the feed with the `activity_types[]` filter:

```
GET /v1/compliance/activities?activity_types[]=org_domain_removed
```

The `domain` field names the email domain that was removed from the organization. The relevant part of a result looks like this:

```json
{
  "type": "org_domain_removed",
  "domain": "example.com"
}
```

The `actor` field shows who carried out the removal. Jonas should not count on `domain` always having a value: it is optional and nullable, so it can be absent or null.